**Q: My Claude Managed Agents session started fine in our EFS workspace, so I told the team its prompts aren't retained. Was I right?**

You'll need to correct that. Being able to run a session doesn't mean Enterprise Frontier Safeguards (EFS, in beta) covers it. Claude Managed Agents sessions aren't eligible for Zero Data Retention (ZDR). Anthropic stores the data of every session, prompts and responses included, and that stored data sits outside EFS.

Don't generalize from the successful start either. EFS supports Managed Agents only partly: sessions can run in some workspaces that use EFS, not in all of them. Check the limits on Claude Managed Agents for each EFS workspace where you plan to run sessions.